Opening a forecast built by an agent, Tomasz, a junior analyst, sees numbers in four font colors and cannot tell which ones he may change to test a downturn.

The colors follow what the `xlsx` skill in the Excel demo of Anthropic's claude-agent-sdk-demos repository calls industry-standard conventions for financial models. They apply unless the user or an existing template says otherwise. Blue text (RGB 0,0,255) marks hardcoded inputs, meaning typed-in values, and numbers users will change for scenarios. Black text (RGB 0,0,0) marks all formulas and calculations. Green text (RGB 0,128,0) marks links pulling from other worksheets in the same workbook. Red text (RGB 255,0,0) marks external links to other files. For his downturn scenario Tomasz edits the blue numbers, since black, green and red cells are calculated or pulled from elsewhere.